Cataloguing a museum's collection takes weeks, so the Claude API agent doing it works in many separate sessions. Each morning it spends a long stretch rereading scattered notes before it knows which objects are done. The trouble lies in its state artifacts, the saved material that carries progress from one session to the next. For any agent that spans multiple sessions, those artifacts should be designed with one goal in mind: a new session recovers its context quickly. The developer might, for example, have the agent keep a brief record of finished rooms and the next shelf to process. Claude Platform offers a concrete approach to follow, the memory tool's multisession pattern. Anthropic's engineering article "Effective harnesses for long-running agents" is further reading on the same subject.